**Do I have to merge inherited Claude Tag settings myself in HCL to work out what a Slack channel actually uses?**

The Anthropic Terraform provider can read that result for you. A channel or workspace inherits a setting that it doesn't store, so the stored settings and the ones in effect can differ. The data sources for a single channel (`anthropic_beta_claude_tag_slack_channel`) and a single workspace (`anthropic_beta_claude_tag_slack_workspace`) accept this argument:

```hcl
include_inherited = true
```

With it, the data source reads the settings that apply after inheritance instead of the stored ones. Use the stored view to learn what is saved on that channel or workspace itself, and the inherited view to learn what applies there. The Claude Tag API is in beta, for Claude Enterprise organizations only.